Anneke builds mobile games and likes that the security-guidance plugin checks Claude Code's edits for vulnerabilities without being asked. She wants the same timing for a check of her own, a script that flags oversized asset files. At the moment she runs it by hand whenever she remembers.

Hooks fit this need. A hook is the Claude Code mechanism for running your own code at specific points in Claude's loop, and the security-guidance plugin is built entirely on hooks, so Anneke can attach her script to the same lifecycle points. The plugin uses `PostToolUse` on `Edit`, `Write`, and `NotebookEdit` for its per-edit pattern match, `Stop` for its end-of-turn diff review, and `PostToolUse` on `Bash`, filtered to `git commit` and `git push`, for its commit and push review. It also registers `SessionStart` and `UserPromptSubmit`.

For a check after each turn, `Stop` is the matching event.